Seeing which channels exist, whether a channel has API access, whether an event's channels are activated, and who the current user is are four checks that matter when streaming from Claude. The tool names that correspond to them, in that order, are `list_channels`, `check_channel_api_access`, `check_event_channels_activation` and `get_current_user`. They are part of Restream, the Claude marketplace plugin for live streams on 30+ destinations.